**An old blog post says Claude's search result blocks are "beta only, header required." How long was that true, and on which platforms did it change?**

It was true for about five weeks. Search result content blocks, which give RAG applications natural citations with source attribution, launched in beta on July 3, 2025. Turning them on then required the beta header `search-results-2025-06-09`. On August 8, 2025 the feature came out of beta on the Claude API and Vertex AI, and that header was no longer required there.

Amazon Bedrock was not part of the August change. Search result content blocks became available on Bedrock with no beta header required on November 21, 2025.